A platform architect at a logistics firm is writing a design review. The team wants its agents to wake up on things that happen in other systems, and the review has to say how mature the Model Context Protocol (MCP) feature for this is, who looks after it, and where engineers can read the exact rules.

The feature is MCP Events, the official extension identified as `io.modelcontextprotocol/events`, which lets a client subscribe to upstream events. It carries two separate status labels. Its proposal, SEP-3415, is Final, while the extension itself is in Beta, so the review should record it as Beta rather than reading "Final" as the extension's status. The Tasks and Events Working Group maintains it. Engineers who need the full specification find it in the `modelcontextprotocol/ext-events` repository on GitHub, at https://github.com/modelcontextprotocol/ext-events.